`docker compose up -d` is the command that picks up a change to `.env` in the self-hosted Claude Managed Agents Compose stack, because a restart doesn't reread that file. An edit to the settings file, `compose.config.yaml`, calls for a restart instead, run from the directory that holds the file and followed by a status check:

```bash
docker compose restart cma-server
docker compose ps cma-server
```

The second command should show `healthy`. The check is needed because the restart succeeds even when the server is unable to start.